"Always allow" is a Cowork option for connector tools. With it enabled for an organization, a member can approve a connector tool that can make changes once, and later uses of that tool are allowed automatically. With it disabled, every use of such a tool requires approval. Read-only connector tools are not affected by the setting in either state. The Claude Compliance API records the toggle as `org_cowork_mcp_always_allow_enabled` or `org_cowork_mcp_always_allow_disabled`.